A backend developer for a recipe-planning service hoped to stop resending the model's earlier reasoning on every turn. He added one setting, and his requests look identical to yesterday's.

He used context editing, a beta feature of the Claude API, with the thinking-clearing edit. In the Python SDK, these arguments go to `client.beta.messages.create`:

```python
betas=["context-management-2025-06-27"],
context_management={"edits": [{"type": "clear_thinking_20251015"}]},
```

The Claude Cookbook notebook "Cost Optimization on the Claude API" (August 9, 2026) describes the same outcome. On the Sonnet model that the notebook uses, `clear_thinking_20251015` keeps all prior thinking by default, so adding the edit with default settings does not change the request. The notebook ran it with `thinking={"type": "adaptive"}` at medium effort. The statement covers that Sonnet model only, so on another model he should check by measuring.